"I capped it at 1,500 tokens, so why did one request produce more advice than that?" asks the developer of a bakery's production planner. A fast model builds the overnight baking schedule and turns to a stronger model for planning, and in this request it did so four times.

The planner uses the Claude API advisor tool (beta), whose two optional caps have different scopes. `max_tokens` bounds the advisor model's total output, thinking plus text, per call, so each consultation gets its own limit. `max_uses` counts advisor consultations per request. To limit both how often and how much, the developer sets both in the tool definition:

```json
{
  "type": "advisor_20260301",
  "name": "advisor",
  "model": "claude-opus-5-5",
  "max_uses": 2,
  "max_tokens": 1500
}
```

A request now allows two consultations, each with up to 1,500 tokens of advisor output.